**We're about to recruit a fundraiser, and I'm curious whether Claude Academy has anything on hiring or if it's all grants and donors.**

Hiring is covered too. The example "Hire and onboard a new team member with Claude" follows an operations manager who has an open seat for a development associate. It doesn't stop at filling the position: the span runs from the open role through the new person's first 90 days, so both hiring and onboarding are included. You'll find it in Claude Academy's Claude for nonprofits collection, alongside the other examples listed under "See Claude for Nonprofits in action."